The † footnote in the Claude for Financial Advisors pre-meeting template reads "† flagged by [platform] for discussion; not a recommendation". It closes section 7, Talking Points & Anticipated Questions, of the client review prep document. The footnote is conditional: it is included only when a line within section 7 is marked with †.